At the end of a pilot project, an operations engineer named Diego is writing a cleanup tool. His colleagues use the words "remove" and "put away" loosely, and he wonders whether these amount to one API call with an option or to two different calls.

They are two calls. The Claude Memory Stores beta API has a delete operation and an archive operation for a memory store, and they differ in both method and path:

```
DELETE /v1/memory_stores/{memory_store_id}
POST /v1/memory_stores/{memory_store_id}/archive
```

The DELETE request on the store's own path deletes the memory store. Archiving is done with a POST to the same path plus the `/archive` suffix. Diego's tool gets two separate commands, one wired to each endpoint, and both take the `memory_store_id` of the store in question.